**Form 20A for our Claude order is filled in. Where does it go?**

It goes to the California Department of Technology (CDT), and the method depends on what kind of organization you are. State entities submit it through the OSTP Intake portal. Local agencies email the completed form to CDTStatewides@state.ca.gov. This submission is the last of three steps for ordering Claude through CDT's Statewide IT Shared Services (SITeS) program. The earlier two are working with Anthropic's public sector team to right-size the order, and completing Std. Form 20A (Statewide Telecommunications/IT Order Request) with only the needed SKUs from Exhibit B of the contract. CDT administers the contract, agreement STP-GENAI-26-ANTHROPIC.